A literature-review product for graduate students handles some requests with three papers and others with hundreds. The developer wants the inexpensive reader agent used at both scales.

Claude Managed Agents (beta) offers a coordinator two delegation routes. Subagent threads are context-isolated conversations for individual tasks. Workflow runs suit work with many pieces, such as hundreds of documents. To send reading to the cheaper worker on both routes, the lead lists it under each one and disables `inline_agents` in both.

With `worker` already created on `claude-haiku-5-5`, the Python call to `client.beta.agents.create` for the lead includes:

```python
multiagent={"type": "multiagent_20261001",
            "subagents": {"type": "enabled",
                          "predefined_agents": [worker.id, {"type": "self"}],
                          "inline_agents": {"type": "disabled"}},
            "workflows": {"type": "enabled",
                          "predefined_agents": [worker.id],
                          "inline_agents": {"type": "disabled"}}}
```

The lead's `system` prompt then says when to spawn the worker and when to start a run.